**I attached a text file full of steps, and Claude asked me before doing them. Why?**

*I dropped a text file of instructions into Claude Desktop at work with no message about it. I expected Claude to just start.*

That is the usual behavior with Unified Claude, the single **Claude** tab for chats and tasks, in Claude Desktop on third-party platforms (3P), version 20.10192.0 or later. When you attach a text file without saying what to do with it, and the file contains instructions, Claude usually asks you before it follows them. To have Claude follow the instructions right away, say so in your message. For example, attach the file and write, "Follow the instructions in this file."